An error from a Claude workspace rate limit update doesn't always mean that nothing changed. When the cause is an invalid entry in the `limits` array, the 400 error arrives before any write, because validation covers the whole request up front. When the request was valid and a failure occurred while applying an entry, earlier entries stay applied, since they are processed one by one. Partial updates are thus possible with the Rate Limits API's Set Workspace Rate Limits endpoint after validation succeeds.